Taplio is a plugin listed on the Claude marketplace at claude.com/marketplace/plugins/taplio. Its listing describes it as a way to run a LinkedIn account by talking to Claude. Three jobs head the description: scheduling content, pulling inspiration from what Taplio describes as a database of 5M+ viral posts, and getting analytics back as plain answers. The user makes requests in plain language, and according to Taplio the work gets done without switching tabs or copying and pasting.